The Code with Claude session "How we Claude Code" is described as a hands-on exercise in two steps. Participants first configure a real repository the way Anthropic does internally, using four elements: project context files, custom commands, hooks and subagents. Next, they run the same task twice, once with the stock Claude Code setup and once with the tuned one. The listing says this comparison lets attendees see the difference for themselves.